The individual responses of a message batch are read from their own path, /v1/messages/batches/{message_batch_id}/results, with a GET request. They do not arrive as a `BetaMessageBatch`, the type that `client.beta.messages.batches.retrieve` returns, but as `JSONLDecoder[BetaMessageBatchIndividualResponse]`. With the Anthropic Python SDK's beta namespace, the way to get them is to pass the batch's ID to `client.beta.messages.batches.results`.

```python
client.beta.messages.batches.results(message_batch_id) -> JSONLDecoder[BetaMessageBatchIndividualResponse]
```